**Can I combine a JSON response schema with strict tools in one Claude API request, or must I pick one? And if I combine them, what comes back?**

You can use them independently or together. JSON outputs (`output_config.format`) set the format of Claude's response, and strict tool use (`strict: true` on tools) guarantees schema validation on tool names and inputs.

With both enabled, the response can take either of two forms. Claude might call the tool first, which produces a `tool_use` block, or it might respond with the JSON, which arrives in a `text` block. Your code should therefore check each content block's type before handling it: treat `tool_use` as a tool call and parse `text` as the JSON answer.